Here is fallback credit in USD for one pair of models. The Claude Platform beta reprices cached tokens when a refused request is retried on another model. A request reads 100,000 tokens from Claude Opus 5.5's cache and is refused, and the retry goes to Claude Opus 4.8, where the prompt has the same count. With the credit token, those tokens are cache reads at $0.50 per million, or $0.05. Without a token, they are 5-minute cache writes at $6.25 per million, or $0.625. Other models have different figures.